Marisol estimates jobs at a machine shop. A request for quote (RFQ) lands with no surface finish given anywhere, and its cover email asks for one delivery date while the spreadsheet asks for another. She wants to see at a glance which problem is whose.

The customer-inquiry-intake skill in Anthropic's Claude for Manufacturing plugin, found in the anthropics/claude-plugins-official repository, sorts such gaps into two separate lists called registers. The missing register holds requirements that were never stated, such as the finish, and these need a question to the customer. The ambiguous register holds requirements stated two different ways, such as the dates, and these need a decision. Each register says why an item matters. The ambiguous one also carries every value found, with its source, so Marisol sees both dates and where each came from.